Two copies of `rxjs` in one dependency tree can cause `instanceof` checks to break. This matters in Anthropic's copilot-kit-ag-ui quickstart, a chat app for a Claude Managed Agent, because RxJS observables pass between the CopilotKit runtime and the AG-UI client. To avoid the problem, the project makes every part of the workspace use the same single copy by fixing one version of the library through `overrides` in `package.json`.